**Silent endings of a Linked billing connection**

Linked billing (Claude Platform, beta) bills an app's usage to a customer's Claude organization through a connection. Anthropic emails nobody at the customer when that connection ends because:

- An Admin of the app's organization unlinks the customer in the Console.
- The app's back end reuses a refresh token more than 30 seconds after its first use.
- The approving test user is removed from the app's **Test users** list.
- The app is deleted, ending every connection at once.

A fresh approval with other scopes is also silent, but it replaces the connection with a new one and keeps the customer linked.